# Worked example: an afternoon on Claude Code 2.1.174

A developer has updated Claude Code, Anthropic's coding agent, to version 2.1.174 and meets several recent changes in the course of ordinary work.

She starts in one project directory and then needs to continue in another. She runs `/cd`, a command added in 2.1.169, and the session moves to the new working directory with its prompt cache unbroken.

Next she opens `/plugin` and browses a marketplace's plugins. The search bar there dates from 2.1.172. That release also changed Claude in Chrome so that browser tools load in a single batched call, where each tool had previously needed its own, and it put a `model` attribute on the `claude_code.lines_of_code.count` OTEL (OpenTelemetry) metric.

With her change written, she runs `/code-review` without being signed in to claude.ai. The `ultra` option is still listed, as it has been since 2.1.172, and it explains that the cloud review requires a claude.ai account. In a remote session she sees no promotion of `/loop`. Version 2.1.172 stopped promoting it there, since pending loops don't keep the container alive.

In fullscreen mode she turns to `wheelScrollAccelerationEnabled`, new in 2.1.174, to disable mouse-wheel scroll acceleration.

Finally, in VS Code, she runs `/usage` to open the Account & usage dialog. Usage attribution was added to it in 2.1.174. It shows cache misses, long context and subagents, with breakdowns per skill, agent, plugin and MCP, over the last 24h or 7d.